**My understanding is that the notes Claude writes for Armanino's clients are pretty short, just a few sentences. Is that right?**

That's correct. Maliq Lawrence, Product Manager at the accounting firm Armanino, said the output runs about three to four sentences, and that the input is brief too. As he described it in Anthropic's case study, "We're able to provide Claude a small prompt and it gives us a really nice personalized text." According to Lawrence, that text delivers exactly what Armanino needs from the client in order to fulfill the request. These notes come from Armanino's document request tool, which auditors use when a client has sent an incorrect document.